**The `spend_limit_increase_request` object**

`spend_limit_increase_request` is the object type returned by the Claude API's Approve Spend Limit Increase Request endpoint. Besides `type`, it has these fields: `id`, `actor`, `created_at`, `period`, `resolution`, `resolved_at`, `resolved_by`, `spend_limit`, `spend_summary` and `status`. The `actor` field identifies who submitted the increase request. The `status` field holds one of three values: `"approved"`, `"denied"` or `"pending"`.